**What comes back after I register a certificate on a tunnel with the Claude API?**

Create Tunnel Certificate (`POST /v1/tunnels/{tunnel_id}/certificates`) returns a `BetaTunnelCertificate` object, which represents a CA certificate attached to a tunnel. Its fields are `type` (always `"tunnel_certificate"`), `id`, `archived_at`, `created_at`, `expires_at`, `fingerprint` and `tunnel_id`. A 200 response has this shape, shown with placeholder values:

```json
{
  "id": "id",
  "archived_at": "2019-12-27T18:11:19.117Z",
  "created_at": "2019-12-27T18:11:19.117Z",
  "expires_at": "2019-12-27T18:11:19.117Z",
  "fingerprint": "fingerprint",
  "tunnel_id": "tunnel_id",
  "type": "tunnel_certificate"
}
```

The endpoint is part of the Tunnels API, a research preview that requires the `anthropic-beta: mcp-tunnels-2026-06-22` header and may change without a deprecation period.